**Load order of user-level and project rules in Claude Code**

User-level rules, the personal files in `~/.claude/rules/`, are loaded by Claude Code before project rules, the files in a project's `.claude/rules/`. A project rule therefore appears later in Claude's context than a user rule. This ordering isn't an override: neither set replaces the other. Where a user rule and a project rule disagree, Claude may follow either one, so keep the two sets consistent.